**Q: My parser treats `list_cost` in a Managed Agents `session.usage` event as a plain number, and it broke. Isn't it a float with sub-cent precision?**

A: Neither assumption holds. In Claude Managed Agents, `list_cost` on the `session.usage` event (the snapshot of a session's cumulative usage) is an object with two fields, in the shape `{amount, currency}`. Your code needs to read `amount` for the value and `currency` for the currency it is expressed in.

On precision, the platform rounds `list_cost` to the nearest cent, so fractions of a cent are not visible in it. Per-thread `list_cost` figures are rounded independently of the session's figure, which is one reason they don't add up to it. When you need the session's cost, take the session-level `list_cost`.